**`input_tokens` is one of three input counters**

The `input_tokens` usage field reports only part of a request's input once Claude prompt caching is in use: the tokens after the last cache breakpoint (the final `cache_control` marker) that aren't cached. With cached content present, it is typically much smaller than the full input. The real figure comes from adding all three fields:

```text
total_input_tokens = cache_read_input_tokens + cache_creation_input_tokens + input_tokens
```

Understanding both costs and rate limit usage on the Claude API depends on this breakdown.